**Stops after which scripts keep calling tools**

Some stops let open scripts go on making calls and don't end those scripts when your next message arrives; the agent may read the message while they are still open. For a primary thread in Claude Managed Agents with async tools (a beta), these stops are `compaction_limit_reached_error` at the compaction limit, `tool_use_limit_reached_error` at the tool use limit, `billing_error`, and other model request errors whose `session.error` event has the `retry_status` type `exhausted`. One caveat applies to `billing_error`: that error can be the reason the `auto` permission policy denies a call.